While reviewing a settings file before a Claude apps gateway rollout, Dalia notices a line that doesn't look related to signing in and considers deleting it to keep things tidy. Half of her analysts use Claude Code from inside the Claude Desktop app.

The line is `"parentSettingsBehavior": "merge"` in Claude Code's `managed-settings.json`, and Dalia should keep it. Claude Desktop delivers an egress allowlist, a list of permitted outbound destinations, to the Claude Code sessions embedded in it. Setting `parentSettingsBehavior` to `"merge"` keeps that delivery working in a gateway deployment. It sits in the file alongside the two login keys that route `/login` to the gateway:

```json
{
  "forceLoginMethod": "gateway",
  "forceLoginGatewayUrl": "https://claude-gateway.internal.example.com",
  "parentSettingsBehavior": "merge"
}
```